**Does Claude actually do anything with the "why" behind an instruction, or am I wasting tokens explaining myself?**

The explanation does real work. When a prompt includes the context or motivation for an instruction, meaning the reason a behavior matters, Claude learns more about your goals and can return more targeted responses. Claude can also generalize from the explanation you give it.

For example, a prompt can forbid ellipses and add that the output will be read aloud by a text-to-speech engine that cannot pronounce them. Claude then knows both the rule and the goal that the rule serves. The technique is a general prompting principle for current Claude models, including Claude 4.6 and later models and Claude Haiku 4.5.